**Governing Auto mode and approvals in Claude Desktop on 3P**

Whether Auto mode is allowed in Claude Desktop on 3P (third-party) depends on `autoModeEnabled`. Its classifier model is set in `autoModeClassifierModel`, and its rules are set in `autoModeRules`. Two other modes have keys of their own: bypass permissions mode is disabled through `disableBypassPermissionsMode`, and the "Skip all approvals" mode is allowed through `skipApprovalsEnabled`. These settings are grouped under Capabilities, and all five work with the Admin Console too.